Turn-scoped system messages in the Claude Messages API have beta status and require the header `mid-conversation-system-clear-at-2026-08-21`. They are `role: "system"` messages that the model receives for one turn only. Availability matches other mid-conversation system messages. The platforms are the Claude API, Amazon Bedrock (for bedrock-runtime, InvokeModel only, not Converse), Claude Platform on AWS, Claude Models on Google Cloud (Anthropic managed and Google managed), and Microsoft Foundry.